**Q: I've always treated a tool's description as a comment for other developers. Does the wording matter to Claude at all?**

It does, because the definitions are passed to Claude in the request's `tools` parameter. The Claude Cookbook recipe "Creating a customer service agent with client-side tools" (April 3, 2024; `anthropic` Python SDK, model set to `claude-opus-5-5`) concludes that clear tool descriptions and schemas are what enable Claude to understand and use its tools effectively when assisting customers. Its descriptions state what the tool does and what it returns, and each schema describes the inputs and marks the required ones:

```python
{
    "name": "cancel_order",
    "description": "Cancels an order based on the provided order ID. Returns a confirmation message if the cancellation is successful.",
    "input_schema": {
        "type": "object",
        "properties": {
            "order_id": {
                "type": "string",
                "description": "The unique identifier for the order to be cancelled.",
            }
        },
        "required": ["order_id"],
    },
}
```